`.thinking(ThinkingConfigEnabled.builder().budgetTokens(N).build())` is the Java SDK line that enables thinking on Claude models from before the 4.6 generation. N is a fixed budget of thinking tokens, and it has two limits on the Claude API. It cannot go under 1024, and it has to be less than the request's `maxTokens`. The builder fragment below meets both limits, because 4096 is above the minimum and below 16000:

```java
.maxTokens(16000L)
.thinking(ThinkingConfigEnabled.builder().budgetTokens(4096).build())
```